**Connecting whether or not the bot was waiting**

A Zoom Real-Time Media Streams (RTMS) start notification may arrive while code is waiting for that meeting, or when nothing is. The RTMS bot example in the partner-built Zoom plugin for Claude covers both cases. From the `meeting.rtms_started` payload it takes `uuid`, `signaling_url`, `media_url` and `session_key` out of `event.payload.object` and gathers them as `rtmsInfo`. If a waiter is registered under the meeting UUID, it receives that object; otherwise the example makes a "proactive start" with `connectToRTMS`. Waiters are tracked in a Map named `pendingConnections`.

```javascript
const pendingConnections = new Map();  // Track webhook waiters

const waiter = pendingConnections.get(rtmsInfo.meetingUuid);
```